**I'd like my new skill version to have a better description. I assumed I'd add a description field to the upload form on the Claude API, but I can't find one.**

The body of Create Skill Version, `POST /v1/skills/{skill_id}/versions`, lists only `files[]`, the array of files to upload. The description comes from those files: the `description` field of the returned `SkillVersion` object is extracted from the SKILL.md file in the skill upload. To get different wording, edit SKILL.md, keep it at the root of the upload's single top-level directory, and post the files as a new version. Then read `description` in the response to see what the Claude API extracted.